**How to pilot Claude in Chrome with a small group**

These steps are for owners of Team and Enterprise organizations who want to test Claude in Chrome, the extension that lets Claude read, click, and navigate websites, before offering it widely.

1. **Enable the extension at the organization level.** The **Enable for your team** toggle is in Organization settings > Claude in Chrome.
2. **Configure a restrictive allowlist.** An allowlist names the sites Claude is permitted to access. Limit it to specific sites you trust.
3. **Limit who can install the extension, using your IT controls.** Most Enterprise organizations already manage Chrome extensions, and those existing controls can restrict installation to the pilot group.
4. **Share "Use Claude in Chrome safely" with the pilot users.**
5. **Gather feedback and expand access over time.**

Step 3 relates to how the extension reaches browsers. Once Claude in Chrome is enabled, there are two routes. With self-service, users install it themselves from the Chrome Web Store. With managed deployment, you push it to specific users or groups through your existing Chrome management tools, such as the Google Workspace admin console or MDM.

Anthropic recommends giving users three Help Center articles before they start:

| Article | What it covers |
|---|---|
| Get started with Claude in Chrome | Installation and core capabilities |
| Use Claude in Chrome safely | Risks and best practices |
| Claude in Chrome permissions guide | How users control what Claude can access |